# Style guide: wording status labels for Compliance API lookup failures

An internal tool that wraps the Claude Compliance API shows operators a short label when a lookup fails. Each label below claims only what the API's responses support.

**"Malformed session ID."** Use it when a session call returns 400 Bad Request because the ID is not a well-formed `clls_` identifier (local sessions, on users' machines) or `cse_` identifier (remote sessions, in the cloud). A well-formed ID with no readable match gets 404 `not_found_error` and needs a different label.

**"Session not readable with this key."** Prefer this to "Session deleted" for a session 404. A session in an organization the key cannot read also returns 404, as `Remote session not found.` or `Local session not found.`, and the local case includes IDs from another parent organization.

**"Document missing or deleted."** This fits a text project document (`claude_proj_doc_...`, never a project file) that returns `No project document found with the provided id.` from the content or metadata endpoint, or `No project document found with the provided id, or it has already been deleted.` from `DELETE /v1/compliance/apps/projects/documents/{document_id}`.

**"Document deleted."** Upgrade to this label after `GET /v1/compliance/apps/projects/{project_id}/attachments` shows current attachments without the document. The detail line can give the uploader, upload time and project from the `claude_project_document_uploaded` activity record. Leave the name field out of that template, because the record has no document name.

**"Project deleted."** Back this with a `claude_project_deleted` event. The Activity Feed keeps such lifecycle events, `claude_project_created` included, after the project is gone.

**"Project not returned; no deletion event."** Use this when the event is absent. Deletion by the organization's retention policy writes no `claude_project_deleted` activity, so the label must not promise that the project survives.